**Q: I've always grabbed Claude's reply with `response.content[0]`. Is that still safe?**

Don't rely on it. A Claude API response can start with a thinking block, in which case the first item in `response.content` is not the text you want. Select the block by its type instead of its position. The Claude Cookbook's synthetic test data notebook, which uses the `anthropic` Python SDK with `claude-sonnet-5-5`, does it this way:

```python
message = next(block.text for block in response.content if block.type == "text")
```

This walks the content list, passes over any block whose `type` is not `"text"`, and returns the text of the first one that matches, whether or not a thinking block precedes it.